**Q: I'm in procurement, not a lawyer. Will the ai-governance-legal plugin block me from getting a redline of a vendor AI contract until an attorney signs off?**

No. The gate in the `/vendor-ai-review` skill (Anthropic's claude-for-legal repository) applies to signature, not to drafts. Review and redline drafts for attorney consideration do not require it. Before recommending signature of the version your company will execute, Claude is told to read `## Who's using this` in `~/.claude/plugins/config/claude-for-legal/ai-governance-legal/CLAUDE.md`. If the Role there is Non-lawyer, Claude says that signing the agreement has legal consequences and asks whether you have reviewed it with an attorney. It is instructed not to proceed past that gate without an explicit yes.